**When a Claude Tag session loads its connectors**

A Claude Tag session loads its connectors at the moment it starts. In Slack direct messages, this means an existing DM thread keeps the connector set it began with and doesn't pick up later changes. After you connect or reconnect a connector on claude.ai, send Claude a new top-level direct message so that a session starts with the updated set.